**A parser crash and a suspicious zero**

An engineer at a retail chain tracks how much each employee has spent on Claude this month. His integer parser crashes on `"12050.5"`, and on another morning a heavy user suddenly shows no spending at all.

Both results match how List Effective Spend Limits (`GET /v1/organizations/spend_limits/effective`, Claude API) reports `period_to_date_spend`. The field is the member's spend so far in the current period, given as a non-negative decimal string in the minor unit of `currency`, cents for USD. Metered usage is not rounded to whole cents, so the value may carry up to three decimal places and needs a decimal parser.

The zero has a second possible meaning: the field reads as `"0"` when the spend reading is temporarily unavailable, so it does not prove that nothing was spent. The endpoint supports Claude Enterprise organizations only, not Claude Console organizations.